Support for Claude Managed Agents (beta) does not extend to every cloud platform client that the Anthropic Rust SDK ships. Exactly two of them carry the methods for agents, environments and the feature's other resources. A developer who finds those methods absent on a platform client should check which one is in use: the supported pair is `platforms::aws` and `platforms::google_cloud`.